A solo founder is debugging her meal-planning app late in the evening. She has an Anthropic API key and the ID of a Claude Managed Agents session, and she wants a quick look at its threads from the terminal without writing a program.

One curl command against the Claude API does it. The beta List Session Threads endpoint lives at `https://api.anthropic.com/v1/sessions/$SESSION_ID/threads`, and the request carries a version header, the Managed Agents beta header and the API key as a bearer token:

```bash
curl https://api.anthropic.com/v1/sessions/$SESSION_ID/threads \
    -H 'anthropic-version: 2026-10-21' \
    -H 'anthropic-beta: managed-agents-2026-04-01' \
    -H "Authorization: Bearer $ANTHROPIC_API_KEY"
```

She sets `SESSION_ID` and `ANTHROPIC_API_KEY` in her shell first. A 200 response returns JSON with the threads in `data` and a pagination cursor in `next_page`.